While a cloud session is being provisioned, there is nothing to read from it yet. A Claude Enterprise client that asks the Compliance API's remote messages endpoint for its transcript during that time receives 404, and this lasts until provisioning is complete. The sign to check beforehand is a `status` of `pending`. The other values are `active`, `paused`, `archived` and `failed`; none stands for deletion, since the API does not return deleted sessions.